**When the first MCP tunnel host is already right**

If the first host of a Docker Compose Claude Enterprise MCP tunnel has the correct values and the server certificate came from the setup component, the stored domain stays and setup isn't run again. The work is confined to the added host with the bad value: fix its `.env`, give it a connect token when the tunnel ID changes, and copy over the first host's certificate. That copy goes to no other host, and it is the step that applies the change. For research preview tunnels, this holds on release 3.0.0 and up.